The quickstart setup for MCP tunnels combines a local Docker Compose deployment with manual credential provisioning. MCP tunnels, in research preview on Claude Platform, connect Claude to a private MCP server, and this combination is the shortest path for testing one locally. Under manual provisioning, the developer copies the tunnel's domain and token from the Claude Console and uploads a CA certificate there by hand. Production deployments are handled by two other guides, Deploy with Helm and Deploy with Docker Compose.